Marcus has just taken over administration of a design agency's Claude Enterprise account, which is on a usage-based plan. His predecessor's handover notes say the agency opted out of global routing some time ago. Marcus wants to see where the control for keeping Claude's processing in the United States lives, and whether he should change it today.

The control is US-only inference, which runs the model's processing of requests on US servers. It is off by default, and it is turned on in Organization settings > Data and privacy > US-only inference. Marcus should hold off on changing it, though. Anthropic advises two groups to contact their account team to confirm settings and pricing before making changes: organizations whose contract includes US-only terms, and organizations that previously opted out of global routing. The agency belongs to the second group, so his first step is a message to the account team.